Being accepted at any position is unusual for a system-role entry in Claude API `messages`. Ordinarily it cannot be `messages[0]`, must follow a user message (or an assistant message ending in server-tool use), and must be last or precede an assistant turn. One kind is exempt when alone, though good practice is to add it after all previously sent content and never move it. Next to a content-bearing system message, both obey the ordinary rules. That kind is the effort-only message, `content: []` with `output_config`, from the beta `mid-conversation-output-config-2026-07-01`.